The security contact is a required entry in the Verification Portal application that a company using Claude through a vendor files from that vendor's link, seeking zero data retention or Enterprise Frontier Safeguards (beta) from Anthropic. Two conditions apply to the contact: it has to be reachable 24/7, and it has to be on the company's email domain. The company's security team is the group to ask for it.